**Q: I grab the first content block of each successful Claude batch result and read its text. A reviewer flagged it as fragile. What would you write instead?**

Select the block by its type, not its position. For a `"succeeded"` result from the Message Batches API, the Anthropic Python SDK puts the message at `result.result.message`, and its `content` is a list of blocks that each have a `type`:

```python
for result in client.messages.batches.results(message_batch.id):
    if result.result.type == "succeeded":
        msg = result.result.message
        text = next((b.text for b in msg.content if b.type == "text"), "")
        print(f"[{result.custom_id}] {text[:100]}")
```

The `next(...)` call returns the text of the first block whose type is `"text"`. Its second argument is the fallback, so a message with no text block gives you an empty string. Here `message_batch` is the batch you created earlier.